# Worked Example: Four Messy Columns and clean-data-xls

This example follows the instructions in clean-data-xls, a spreadsheet-cleaning skill for Claude from the financial-analysis plugin in Anthropic's anthropics/financial-services repository. The sheet contents are illustrative.

**Scope.** An analyst asks for `A1:F200` to be cleaned. Because a range was given, the skill tells Claude to use it. Without one, the full used range of the active sheet would apply. Claude is then to profile each column, finding its dominant type (text, number or date) and its outliers.

**Findings.** Suppose four columns match the skill's definitions:

- Column A has leading and trailing spaces, a whitespace issue. Double spaces count as well.
- Column B holds numeric values stored as text with a stray `$`, a number-as-text issue. A stray `,` or `%` in a number cell also qualifies.
- Column C is categorical and mixes `usa`, `USA` and `Usa`, a casing issue.
- Column D mixes `3/8/26`, `2026-03-08` and `March 8 2026`, a date issue.

**Fixes.** Where a formula can express the cleaned output, the skill prefers it to a hardcoded value, written in an adjacent helper column so that the change stays transparent and auditable. Its sample formulas match these columns:

```
=TRIM(A2)
=VALUE(SUBSTITUTE(B2,"$",""))
=UPPER(C2)
=DATEVALUE(D2)
```

**Order.** Fixes go by category, not by column position: whitespace, casing, number conversion, dates, then deduplication. Column A is therefore handled first, column C second, column B third and column D fourth. After each category Claude is to show the analyst a sample of what changed and get confirmation before starting the next. It is also to report a before/after summary.